`max_tokens` on the Claude API is a hard limit that applies to one request and covers thinking and text together. Tokens that Claude spends reasoning draw on the same allowance as the answer, so a value set too low cuts the answer off. In a tool loop, where an application makes a series of requests, every request has a separate `max_tokens` limit.